Anthropic's "Zero Trust for AI agents" guide addresses regulated industries directly, naming healthcare, finance, and government among them. For these industries, the guide says, its framework does three things in AI agent deployments: it verifies agent actions, it grants minimum necessary permissions, and it contains damage when compromise occurs. Anthropic offers the framework for evaluation, not as legal, compliance, or security assurance for a particular environment.